**What CRM data Claude Tag can see**

Claude Tag's view of a CRM is limited by the login that the admin connected. Whatever that login can see in the CRM, and nothing beyond it, is what Claude can see when it answers questions in the channel. Claude Tag is Claude added to a team channel as @Claude, and this limit applies to its answers about deals and accounts.